Two questions in the Model Context Protocol (MCP) go to the same group. One asks how durable asynchronous execution, built on the Tasks foundation, should keep developing. The other asks how a server can tell a client about a state change on its own initiative. Both make up the mission of the MCP Tasks and Events Working Group, whose group type is Working Group.